**Approving a block of addresses for Claude access**

Values such as `10.0.0.0/8` and `2001:db8::/32` each stand for a whole block of IP addresses. This format is called a CIDR range. A Claude Enterprise organization that wants to approve network locations for access to Claude can express them this way, because CIDR ranges are supported by IP allowlisting, the Enterprise-only feature that blocks requests from unapproved addresses.